Priyanka teaches a programming course and demos Claude Code on a projector. She doesn't want Claude looking up her other open sessions or writing to them in the middle of class, and asking it not to in each prompt feels fragile.

In Claude Code's cross-session messaging, Claude discovers sessions with the `ListAgents` tool and sends text with the `SendMessage` tool. Permission deny rules that name both tools remove them:

```json
{
  "permissions": {
    "deny": ["SendMessage", "ListAgents"]
  }
}
```

The rule has a side effect. Denying `SendMessage` also removes messaging to subagents and agent-team teammates, because the same tool serves both purposes. Priyanka plans her agent-team lesson for a setup without that rule. These deny rules cover sending and listing; refusing incoming messages takes `crossSessionInbound` set to `refuse`.